**Narrowing or capping a session list in the TypeScript Agent SDK**

To restrict a list of past sessions to a single directory, pass that path to `listSessions()` as `options.dir`. When no directory is given, the result spans every project. To cap how many sessions come back, set `options.limit` to the maximum you want. Neither option has a preset value in the TypeScript Agent SDK (`@anthropic-ai/claude-agent-sdk`): each is `undefined` unless you supply it. This call returns at most five sessions, drawn from all projects:

```typescript
import { listSessions } from "@anthropic-ai/claude-agent-sdk";

const sessions = await listSessions({ limit: 5 });
```